**Q: Every `version` field in the `anthropic_beta_agents` data source is a number, right? I was going to treat skill versions that way.**

No, skill versions are Strings. In the `anthropic_beta_agents` data source of the Anthropic Terraform provider (public beta), `items.skills.anthropic` and `items.skills.custom` have the same two read-only fields, `skill_id` (String) and `version` (String). The Number type applies elsewhere. A predefined workflow agent, meaning a saved agent that a workflow run's plan can use, has a Number `version` at `items.multiagent.multiagent_20261001.workflows.enabled.predefined_agents`. The agent's own `items.version` is also a Number, which starts at 1 and increments when the agent is modified. For a skill, whether read through `anthropic` or `custom`, expect a String.